**How to control output from the MCP Inspector CLI**

The MCP Inspector CLI (`mcp-inspector --cli`) prints the result of one Model Context Protocol request and exits. A few flags decide what that output looks like and where it goes. In these commands, `<server>` is your stdio command, URL or config entry.

**Pipe to another program.** The default, `--format text`, pretty-prints for a human reader. Switch to `--format json` to get a single JSON object on stdout without banners:

```bash
mcp-inspector --cli <server> --method tools/list --format json | jq '.result.tools[].name'
```

**Cut the noise.** Add `-q` or `--quiet` to reduce a run to its result, which is the payload on stdout or the error envelope on stderr if the run fails. Status lines, advisory warnings and a stdio server's own stderr disappear. Output that you explicitly requested stays, namely the `--strict` report and the `--oauth-debug` trace, and so does any OAuth prompt that a person must answer. When a quiet run fails and the cause isn't obvious, repeat it without the flag.

**Save to a file.** Pass `--output <path>` and the result goes to that file in place of stdout. The file's form is set by `--output-format`, whose default, `json`, writes the whole result pretty-printed.

**Save the content itself.** With `--output-format raw`, the file holds the text of the result's text blocks, or the decoded bytes of a single image, audio or blob block. An image tool's result therefore lands on disk as a viewable file:

```bash
mcp-inspector --cli <server> --method tools/call --tool-name render_chart \
  --output chart.png --output-format raw
```

Raw output exists for two methods only, `tools/call` and `resources/read`.